**Q: What counts as "session content" in a Compliance API record for Cowork or Claude Code?**

In Claude's Compliance API, every session record for Claude Cowork or Claude Code carries two kinds of data, session content and session metadata. Anthropic lists three things under session content. The first is the prompts and responses. The second is the content of tool calls, covering web and MCP. The third is the content of skills and artifacts, which is captured as transcript text. Session metadata is the other half of the record and holds identifying details such as the verified user ID and timestamps. Anthropic announced these session records on August 11, 2026.